# Worked Example: Asking Claude to Set Up the Managed Agents MCP Server

A developer opens `managed-agents/mcp-server-typescript` from the anthropics/claude-quickstarts repository and asks Claude to set it up. The project is an MCP server for Claude Managed Agents, and its CLAUDE.md prescribes what Claude should do for setup, extension and debugging requests alike.

**First, the reference.** CLAUDE.md directs Claude to start by invoking `/claude-api`. This skill loads the complete Managed Agents API reference (agents, sessions, events, environments), which Claude is to treat as authoritative for every SDK call instead of guessing at field names.

**Next, the question.** Claude is told to read `./skill.md` and walk the developer through it, opening by asking which client is being targeted. Suppose the answer is Claude Code. Claude Code, like Claude Desktop, takes the stdio path, so that is the checklist to follow. Had the developer said claude.ai, the checklist would have been the one for HTTP, deploy and connector.

**A missing folder.** The developer notices that no `agents/` directory exists. That is expected, because this quickstart creates no agents. What it requires is one environment, created once from `environment.yaml`. The command is written in that file and repeated in `README.md`.

**The finish.** The stdio checklist ends with the `send_message → wait_for_idle` loop, named for two of the server's tools, and with relay-mode Project instructions. A developer on the claude.ai path would arrive at that same loop and those same instructions.